**Who actually shrinks the file? (Python)**

Scaling an image before sending it to Claude takes two tools. An image library does the resampling, and with Pillow that is `image.resize(...)`. The library needs a target, though, such as 924×1307 for a 1075×1520 page bound for a standard-tier model. Anthropic's `resized_size` helper supplies that target and does nothing else, so the two are combined in the last line below, where `image` is a Pillow image.

```python
import math

def count_image_tokens(width, height):
    return math.ceil(width / 28) * math.ceil(height / 28)

def resized_size(width, height, max_edge=1568, max_tokens=1568):
    def fits(w, h):
        return (
            math.ceil(w / 28) * 28 <= max_edge
            and math.ceil(h / 28) * 28 <= max_edge
            and count_image_tokens(w, h) <= max_tokens
        )

    if fits(width, height):
        return (width, height)
    if height > width:
        resized_h, resized_w = resized_size(height, width, max_edge, max_tokens)
        return (resized_w, resized_h)

    aspect_ratio = width / height
    lo, hi = 1, width
    while lo + 1 < hi:
        mid = (lo + hi) // 2
        if fits(mid, max(round(mid / aspect_ratio), 1)):
            lo = mid
        else:
            hi = mid
    return (lo, max(round(lo / aspect_ratio), 1))

image.resize(resized_size(*image.size))
```